**Retrying without restarting a long-running app**

Mei runs a Python service built on the Agent SDK that stays up all day. One call to a connected service failed with `Couldn't read the stored credentials for MCP server "<name>"`, and her habit is to kill the whole process.

She has a lighter option. The message means Claude Code couldn't read the store holding OAuth sign-ins for MCP servers, and the sign-ins are unchanged. How to retry depends on where the message appeared:

* **Agent SDK application that keeps running**: call `ClaudeSDKClient.reconnect_mcp_server()` in Python or `reconnectMcpServer()` in TypeScript, or start a new session.
* **`claude -p`**: run the command again.
* **Interactive Claude Code session**: reconnect the server from `/mcp` if it shows as failed there, then ask Claude to try again.

Once the store can be read, Mei calls the Python method from her running service.